# Quick reference: which credential reads Access Transparency events?

Access Transparency events are `anthropic_access` activities that record Anthropic personnel viewing an organization's covered content. They are read from the Compliance API Activity Feed, and every route below needs the Compliance API to be on.

**Compliance Access Key.** Send it in the `x-api-key` header of `GET https://api.anthropic.com/v1/compliance/activities`, along with the API version header:

```bash
curl --fail-with-body -sS -G \
  "https://api.anthropic.com/v1/compliance/activities" \
  --data-urlencode "activity_types[]=anthropic_access" \
  --data-urlencode "limit=50" \
  -H "x-api-key: $ANTHROPIC_COMPLIANCE_ACCESS_KEY" \
  -H "anthropic-version: 2026-10-21"
```

The response envelope (`has_more`, `first_id`, `last_id`), pagination, and date ranges through `created_at.gte` and `created_at.lt` are common to the entire Activity Feed.

**Admin API key.** This also reads the feed, with one condition on its age. A key created before the Compliance API was turned on can't read it. Turn the API on, then create the key.

**IAM permissions on Claude Platform on AWS.** Two actions are involved. `UpdateComplianceSettings` allows switching the **Compliance API** toggle, and `ListComplianceActivities` allows reading the feed. The `AnthropicFullAccess` policy includes the pair. To reach the toggle, sign in to the Claude Console from the AWS Console with the Admin role and open the Compliance page at https://platform.claude.com/data-controls/compliance.

**While the Compliance API is off.** No credential can read the events during that time, but Anthropic continues to record them. Once the API is back on, the feed returns those events too, so the request above can collect them, with the date filters set to the period in question.